**One agent, three environments: a comparison exercise for Claude Managed Agents (beta)**

A team wants a morning briefing built from a few trade-news sites. They create a scheduled deployment with `POST /v1/deployments`. It receives a `depl_` ID, follows a cron schedule, and starts a session at each firing. The agent uses `web_search` and `web_fetch`, and the team is weighing three environments for the sessions.

| Environment | Does the environment limit the web tools? | What narrows them |
| --- | --- | --- |
| `limited` networking | Yes | `allowed_hosts`, plus agent toolset settings |
| `unrestricted` networking | No | Agent toolset settings |
| Self-hosted | No | Agent toolset settings |

**Limited.** The `allowed_hosts` list applies to both web tools as well, so the news sites belong on it.

**Unrestricted.** The environment imposes nothing on `web_search` or `web_fetch`.

**Self-hosted.** The whole `config` is `{"type": "self_hosted"}`. The `networking` and `packages` settings do not apply, and the two tools are not limited by the environment.

**Exercise.** The team may move between these environments later and wants the briefing confined to its chosen sites throughout. Where should the restriction go?

**Answer.** It belongs in the agent toolset. Each web tool there can be restricted with `allowed_domains` / `blocked_domains` or turned off with `enabled: false`, and those controls are available in both environment types, self-hosted and otherwise. The team sets `allowed_domains` on `web_fetch` and, if it needs no searching, disables `web_search`. Under `limited` networking it also keeps `allowed_hosts` in step with those sites.